**`next_page` token**

`next_page` is the pagination token of the Claude Compliance API directory endpoints, including List organizations and List organization users. When a response has `has_more` set to `true`, send the token back unchanged as the `page` query parameter.

```bash
curl --fail-with-body -sS -G \
  "https://api.anthropic.com/v1/compliance/organizations/91012d09-e48b-438e-a489-1bebfd8fa6f9/users" \
  -H "x-api-key: $ANTHROPIC_COMPLIANCE_ACCESS_KEY" \
  -H "anthropic-version: 2026-10-21" \
  --data-urlencode "limit=500" \
  --data-urlencode "page=page_8aW5kZXgicG9zaXRpb25fdG9rZW5fOTE0"
```

The Compliance API's Activity Feed pages differently, with `before_id` and `after_id` cursors.